Where an ARN came from decides whether it belongs in an AWS KMS key policy for Claude's customer-managed encryption keys (CMEK). Email and chat are never acceptable origins for Anthropic's role ARN. The only value to trust is the one Anthropic lists publicly in its AWS KMS instructions for CMEK, which identifies account `915198916910` and reads in full `arn:aws:iam::915198916910:role/anthropic-cmek-client-us`.